Yuki maintains an internal dashboard with a button that opens a bug report in VS Code as a ready-made prompt for Claude. She had been trimming long reports to stay under 5,000 characters, because longer prompts were not accepted. Her teammates also complain about the questions asked while installing the team's plugin.

Claude Code 2.1.337 (December 4, 2026) changed both behaviors in the VS Code extension. Links that start with `vscode://anthropic.claude-code/open` accepted prompts over 5,000 characters again, so Yuki can drop her trimming for teammates who have updated.

Plugin installs in the extension were changed to ask only for required options that have no default. An optional setting, or a required one that comes with a default, is not asked about. The same change removed the restart banner that used to follow saving those options.